Payroll-prep, a skill in Anthropic's Small Business plugin, has a default for overtime (OT) when a worker's pay rate changes mid-week: the OT premium uses the weighted average rate for the week, unless the owner specifies otherwise. A week with two rates, such as a shop rate and a field rate, is handled the same way. In that case the skill also calls for saying which rates went into the average.